`${CLAUDE_PROJECT_DIR}`, `${CLAUDE_PLUGIN_ROOT}`, and `${CLAUDE_PLUGIN_DATA}` are the path placeholders available to Claude Code hooks. A hook uses them to reference its scripts relative to the project or plugin root, and the reference holds regardless of the working directory at the moment the hook runs. The first is the directory the session started in, the second is a plugin's installation directory, and the third is a plugin's persistent data directory. A typical use is the command `${CLAUDE_PROJECT_DIR}/.claude/hooks/check-style.sh`.